For durable asynchronous execution in the Model Context Protocol (MCP), the existing foundation comes as an extension, identified as `io.modelcontextprotocol/tasks`. A developer who wants to read how it is defined should look for SEP-2663, titled Tasks Extension. The feature goes by the short name Tasks, and the MCP Tasks and Events Working Group is responsible for developing it further.